# Worked example: getting a lab member's RNA-seq skill published to the organization in Claude

Priya, a postdoc, packaged her RNA-seq pipeline as a skill in Claude Science, the set of research features that now runs inside Claude. A skill saves a pipeline so that other people can run the same steps on their own data. Her lab is on a Claude Team plan, and the lab manager, Daniel, holds the Owner role. He wants the skill added for the entire organization.

Daniel can't do this alone. Team and Enterprise plans let an Owner add a member's skill or plugin for everyone, but the member has to publish it first. A plugin, which bundles several skills with the connectors they use, goes through the same process.

**Daniel checks the policy.** He opens **Organization settings > Policy** and looks at the **Publishing** setting. It has to read **Open** or **Requires review**. His lab uses **Requires review**, so he leaves it as it is.

**Priya publishes.** At Daniel's request, she opens her RNA-seq skill and selects **Publish to org**. This step belongs to her, because the skill is hers.

**Daniel approves the request.** Since the organization requires review, he goes to **Organization settings > Requests** and opens Priya's request. He selects **Approve** and then confirms. The approval step applies only when review is required, so under **Open** he would have skipped it.

With the request approved, Daniel moves on to **Organization settings > Plugins**, where he decides how members receive the published skill.